An IT administrator at a logistics firm emails the vendor of its expense-reporting software. She's rolling out the vendor's Claude connector to several hundred employees and doesn't want each of them to stop at a screen asking for approval. She asks whether the company can connect everyone itself.

The feature the vendor's developers need is Enterprise Managed Auth. It's an authentication flow for an MCP (Model Context Protocol) server, the service that Claude users see as a connector. By adopting it, the server supports auto-connect, so an organization can connect its users without a consent screen.

The work starts with the vendor, because the MCP server has to support the flow. Once it does, the logistics firm can connect its employees to the expense connector, and they don't go through the consent screen.